**Q: As far as I can tell, once I submit a Zoom Scribe batch job, checking its status over and over is the only way to follow it. Is that so?**

No, a webhook callback is also available. Batch mode in Zoom Scribe is the asynchronous path that begins with `POST /jobs`, and the Scribe skill in the partner-built Zoom plugin (`anthropics/knowledge-work-plugins`) describes following up by status or by webhook. To set up the callback, configure two fields together: `notifications.webhook_url` and `notifications.secret`. The webhook is optional. It is not among a batch request's required parts, which are `input`, `output` and `config`.